**Q: I heard the Compliance API's session endpoints went stable in August 2026. Does that apply to every product, Claude Science included? And do I need a new key?**

It applied to two products only. On August 26, 2026, the session endpoints left beta for Cowork and Claude Code sessions.

Claude Science was a new addition that day and started in beta. The local session endpoints, which cover sessions on users' machines, began returning transcripts of Claude Science sessions and of Claude for Microsoft 365 sessions in Excel, PowerPoint, Word, and Outlook. Both were in beta for Claude Enterprise organizations.

No new credential was needed. The added transcripts were read with your existing Compliance Access Key and the `read:compliance_user_data` scope.